An accounting firm on Claude Enterprise emails each staff member a monthly Claude usage summary. After moving off `user_usage_report`, the mailer crashes on a row that has no person attached, and a few other rows are not employees at all.

In the beta Usage and Cost Analytics API, an actor is the identity behind a request, which may be a user or something else. Grouping with `group_by[]=actor` alone returns user rows, rows for non-user identities, and an `actor: null` row holding unattributed usage. The legacy `user_usage_report` and `user_cost_report` returned one row per user, and reproducing that takes a filter as well as the grouping:

```
group_by[]=actor&actor_types[]=user_actor
```

With `actor_types[]=user_actor` in place, the mailer receives only users, on either the usage or the cost endpoint.